**I run a two-person shop and do our social posts myself. I assumed the Buffer plugin for Claude was meant for big marketing departments. Is it?**

It isn't limited to them. Buffer's listing in the Claude Marketplace says the social media tool is built for three groups: small businesses, creators and marketing teams. A two-person shop falls under the first of those. The listing also names the goals it has in mind for these users, which are posting to social media consistently and getting better insights into their content. That description is Buffer's own account of its audience.